**`sns.heatmap` in the DCF sensitivity chart**

Seaborn's `sns.heatmap` draws the discounted cash flow (DCF) sensitivity chart in Task 4 of the initiating-coverage skill, from the equity-research plugin in Anthropic's `anthropics/financial-services` repository. With `annot=True` and `fmt='d'`, every cell prints its integer price, and `cmap='RdYlGn'` colors cells on a red-yellow-green scale. The arguments `vmin` and `vmax` fix the color range, at 35 and 95 for the sample data. A later `plt.yticks(rotation=0)` keeps y-axis labels horizontal.

```python
sns.heatmap(df, annot=True, fmt='d', cmap='RdYlGn',
            cbar_kws={'label': 'Price per Share ($)'},
            linewidths=0.5, linecolor='white',
            ax=ax, vmin=35, vmax=95)

plt.yticks(rotation=0)
```